While reviewing a podcast studio's episode-publishing bot, a colleague notices that the history stores each upload confirmation but never the model reply that asked for the upload. Half of every exchange is missing.

An agentic loop on the Claude Messages API adds two messages per iteration. First comes Claude's whole previous response, as an assistant message whose content is `response.content`. After it comes a user message holding the `tool_result` block, or several blocks if several tools ran. In Python, with `tool_use` as the block in which Claude requested the tool and `result` as the tool's output:

```python
messages.append({"role": "assistant", "content": response.content})
messages.append({
    "role": "user",
    "content": [{
        "type": "tool_result",
        "tool_use_id": tool_use.id,
        "content": json.dumps(result),
    }],
})
```

The `tool_use_id` must match the `id` of the call it answers, and that call sits in the assistant message appended just before.